**Grading spend that blurs a cost gap**

Folding the price of grading into each variant's total changes the comparison. When an eval of a Claude application uses a language model to score outputs, that model's spend, once added to both totals, can dampen the gap between a cheap variant and an expensive one, or conceal it. The remedy is to log the LLM judge separately from the system under test. Fields such as `judge_model` and `judge_usage` serve this purpose.